`uriTemplate` is a required string field of `ResourceTemplate`, the Model Context Protocol (MCP) type that describes a template for resources available on a server. In schema version 2026-07-28, its value is a URI template written according to RFC 6570, and it can be used to construct resource URIs. A template for project files can look like this:

```json
{
  "uriTemplate": "file:///{path}",
  "name": "Project Files"
}
```